**A Claude API response that showed zero tokens**

A usage line reading `tokens: 0 in • 0 out • 0 total` appeared in a Claude Cookbook example run dated November 24, 2025, which used `claude-sonnet-4-6` from Python. The response with that line held nothing except eight requests for the mock `get_expenses` tool. All eight had been issued by code that Claude had written earlier and that was running in the code execution environment. This way of working, where Claude's code rather than the model itself makes the tool calls, is named programmatic tool calling (PTC), and the zero count was observed on that one response of the run.